**Extrapolated quantities, new parts and missing rates**

"A price at 50,000 derived from experience at 500 is not a quote." That line explains why a quantity well beyond the plant's experience must be marked as an extrapolation. The same caution covers a new part with no comparable job, where Claude reports the absence instead of offering a confident figure. A missing required rate stops both the job total and the unit price, whatever the route, and Claude identifies the rate along with the lines waiting on it. These failure modes are listed in the `quote-build` skill of Anthropic's Claude for Manufacturing plugin.